Stacking summaries, an older one followed by a newer one, fails on the Claude API with a 400. Each request has a single slot for a summary, and the slot is the very start of the history, on the request that first uses the summary and on all requests after it. The rule applies to the signed `compaction` block that on-demand compaction returns under the beta `compact-2026-09-04`.